**They got the approval, so why doesn't our profile reflect it?**

*Chatty asker:* I asked my end customer about their zero data retention (ZDR) application and they happily said Anthropic approved it. But the Claude API user profile we made for them still isn't showing `active`. What do I ask next?

*Answer:* Ask which organization they linked the user profile to. After the state of the application, this is the second thing to check: the profile should be linked to the same organization that Anthropic approved. Have the customer confirm the two match. If they do, move on to your own side, meaning your prerequisites, the Platform Zero Data Retention terms, and the profile's access type. Until `data_retention_exemption.status` reads `active`, their requests remain in the workspace with 30-day retention.